A sales lead has written a page in Notion describing exactly how her team qualifies a prospect. She would like her AI agents to follow that method rather than improvise, and she wants to see and change which such instructions are switched on.

The Notion connector in the Claude marketplace lets users store skills in Notion, which its listing describes as a way for agents to follow a user's preferences and ways of working. Five of the connector's tools deal with skills: notion-get-enabled-skills, notion-update-enabled-skills, notion-convert-page-to-skill, notion-upload-skill and notion-download-skill. For her situation, the name notion-convert-page-to-skill matches turning her written method into a skill, while notion-get-enabled-skills and notion-update-enabled-skills match checking and changing which skills are enabled.